**What folders does `/plugin-dev:create-plugin` scaffold?**

Phase 4 of this command, part of the plugin-dev plugin for Claude Code, has Claude build the directory tree in bash:

```bash
mkdir -p plugin-name/.claude-plugin
mkdir -p plugin-name/skills/<skill-name>   # one dir per skill, each with a SKILL.md
mkdir -p plugin-name/agents                # if needed
mkdir -p plugin-name/hooks                 # if needed
```

Every skill gets its own directory holding a SKILL.md file. The `agents` and `hooks` folders are created only when the plugin needs them. A `plugin-name/commands/` folder isn't among these steps: the command describes it as a legacy alternative to `skills/` and says to prefer `skills/`.